**Q: A colleague told me Entra tokens don't carry group membership out of the box, so the Claude in Office Python bootstrap example needs a setting switched on. True?**

Your colleague is right. The `groups` claim is not in Entra ID tokens by default, and the Python reference server for the Claude in Office `/bootstrap` endpoint, in anthropics/financial-services, reads group membership from that claim. Enable it for your app under App registration → Token configuration → Add groups claim. For a tenant that doesn't emit the claim, the README offers another route: replace the `groups = ...` line in `app.py` with a lookup against your internal directory.